**Q: I came across something called Adspirer Advertising Agent. What is it, and how does it connect to Claude?**

Adspirer Advertising Agent is a plugin listed in the Claude marketplace. Its purpose is to let you run advertising campaigns from Claude. The connection goes through an MCP (Model Context Protocol) server, which is a service that gives Claude tools to work with outside systems. In this case the server is Adspirer's own hosted one. So the arrangement has two parts: Claude is the place where you work, and Adspirer's hosted MCP server is the route by which the ad campaigns are run. The plugin's marketplace listing names Google Ads, Meta Ads and TikTok Ads among the platforms it covers.